A freelance developer who builds booking sites types a request to his coding agent, reads the answer, and types the next request, all day long. He suspects there are ways of working that go beyond this back-and-forth, but he lacks names for them and doesn't know when each would fit.

Anthropic's June 30, 2026 article "Loop engineering: Getting started with loops" described how the Claude Code team defines agentic loops. It laid out a progression that begins with turn-based loops and moves on to three other kinds:

- goal-based loops
- time-based loops
- proactive loops

Along with the team's definitions, the article offered practical guidance on making that progression and on when to use each kind of loop. The developer can use it to learn the four terms and to decide which kind suits a given job on a client's site.